**`claude_file_`, `claude_proj_file_`, and `claude_proj_doc_`**

These three prefixes begin the IDs of claude.ai project attachments in the Claude Compliance API for Claude Enterprise organizations. `claude_file_` starts the ID of a `project_file`, an upload such as a PDF, image, or spreadsheet. `claude_proj_file_` starts the ID of a `project_file` in the new projects experience, where a project is one ongoing conversation that Claude coordinates. `claude_proj_doc_` starts the ID of a `project_doc`, a plain-text document. The entry's `type` field says which of the two shapes it has.